When a platform has restricted a customer's account but might restore it, the customer's Claude API user profile describes that state as `suspended`. An account the platform has barred is `blocked`, and one that is neither restricted nor barred is `active`. These values reflect the platform's own decisions about the account, and they go in the optional `account_status` field of `external_user_details`.

```json
{ "external_user_details": { "account_status": "suspended" } }
```